**Setting a workspace or base URL for Anthropic-managed Claude on Google Cloud**

A developer calling Claude Models on Google Cloud (Anthropic managed) through the `ant` CLI might reach for `--base-url`, the general override of the API base URL, or for `--workspace-id`. Neither is the flag to use there. That platform has its own set: `--google-cloud-workspace-id` and `--google-cloud-base-url`, along with `--google-cloud-project` and `--google-cloud-location`.

```text
ant <resource> <action> --google-cloud-workspace-id <id> --google-cloud-base-url <url>
```